# Glossary for reading an `ant` worker command line

These terms apply to the `ant` CLI worker that serves a `self_hosted` environment in Claude Managed Agents, a beta feature on the Claude API and Claude Platform on AWS. Several of them appear in this command:

```bash
ant beta:worker poll \
  --environment-id "$MY_ENV_ID" \
  --environment-key "$MY_ENV_KEY" \
  --workdir /srv/agent \
  --log-format json
```

**Environment ID.** The value that picks which environment's queue the worker polls. Supply it with `--environment-id`, or set `ANTHROPIC_ENVIRONMENT_ID` on the worker host.

**Environment key.** The credential that authenticates the worker to that queue. Its flag is `--environment-key` and its variable is `ANTHROPIC_ENVIRONMENT_KEY`. A worker needs both the ID and the key.

**Working directory.** The place where skills are downloaded and where tools read and write files, chosen with `--workdir`. Omitting the flag selects `.`, the current directory. Create the directory first, because it must exist by the time the worker starts. In the command above, `/srv/agent` has to be there already.

**Log format.** Output is `text` unless `--log-format` says otherwise. The `json` value suits structured log ingestion.

**Idle limit and call limit.** The command sets neither one, so their defaults apply: `--max-idle 60s` and `--max-concurrent-calls 1`.

**Base URL.** `ANTHROPIC_BASE_URL` replaces the default API endpoint. It is optional, and you set it on the worker host.

**Webhook signing key.** `ANTHROPIC_WEBHOOK_SIGNING_KEY` verifies incoming webhook payloads. Its home is a webhook handler host, where you set it yourself.